**Q: I assumed the official MCP Registry was a small, hand-picked shortlist of the best servers. Is that the idea?**

No, the aim is broad coverage. The charter of the MCP Registry Working Group counts it as a success criterion that the majority of popular, publicly available Model Context Protocol (MCP) servers are published to the official registry. Ranking or choosing between server implementations on behalf of clients or end users is explicitly outside the group's scope. To grow the catalog, the group takes on documentation, onboarding guides and outreach, and its work items include adoption outreach to maintainers of popular servers (status Ideating, target Q3 2026). What gets published is metadata, since the registry does not host, distribute or execute server code.